A malformed date can make a calendar tool raise an exception in the middle of an agent run on the Claude API. Crashing ends the run, whereas passing the message along gives a model such as `claude-opus-5-6` options: trying again with fixed input, asking the user to clarify, or explaining the limitation. To pass it along, the application catches the exception, puts its text in the `content` of a `tool_result` block, and sets the failure flag. This practice is `is_error` signaling. In Python, `exc` is the caught exception and `block` is the `tool_use` block that requested the tool:

```python
failed = {
    "type": "tool_result",
    "tool_use_id": block.id,
    "content": str(exc),
    "is_error": True,
}
```